**Q: I'm not great at writing prompts. Can Claude walk me through making a recurring task in Cowork?**

It can, through the "Create with Claude" option. In Claude Cowork, click "Scheduled" in the left sidebar to open the **Scheduled tasks** page, click "New task" in the upper right, and choose "Create with Claude." A new task opens, auto-filled with a prompt asking Claude to create a scheduled task. Claude may ask you some multiple choice questions. When it has what it needs, it outputs the task's name, the schedule it will follow, and what the task does. Click "Schedule" to confirm, and Claude creates the task and adds it to the **Scheduled tasks** page.